# Worked example: editing a saved dynamic workflow script in Claude Code

Priya has a saved dynamic workflow script in Claude Code and wants to change it by hand. She runs v2.1.248 and has dynamic workflows enabled, which meets both conditions for the skill she needs first.

**Loading the reference.** Before touching the script, she sends:

```
/workflow-authoring
```

This bundled skill loads the reference for writing dynamic workflow scripts, covering the script API, resume behavior, quality patterns and worked examples. Had she asked Claude to write the script, the step would usually be unnecessary, because Claude normally loads the reference on its own before writing one. Editing a saved script by hand is the case where she runs it herself. On a version earlier than v2.1.248, or with dynamic workflows disabled, the skill wouldn't be available.

**Following the run.** Once the edited workflow is running, she opens the workflow progress view:

```
/workflows
```

The view covers both running and completed workflows, and it lets her watch, pause, resume or save them. She pauses the run to look at its progress and resumes it afterward.

**Checking other background work.** Earlier in the session, Claude delegated a side task to a subagent. To check on it she types:

```
/tasks
```

That command views and manages background work in the current session, and subagents that have finished remain in the list. Typing `/bashes` would have opened the same thing.